**What's the difference between `models.beta` and `models.beta.messages`?**

*Two similarly named packages in the Claude Java SDK. Is one just an alias for the other?*

No, they are distinct packages with different contents. In the Claude API Java SDK, `com.anthropic.models.beta` holds `AnthropicBeta`, the class that supplies the beta-flag constants. One level deeper, `com.anthropic.models.beta.messages` holds the request and response types for the beta endpoint, such as `BetaMessage` and the beta `MessageCreateParams`, which you use with `client.beta().messages()`. A file that needs a beta flag constant as well as beta message types imports from both packages.

```java
import com.anthropic.models.beta.AnthropicBeta;
import com.anthropic.models.beta.messages.BetaMessage;
import com.anthropic.models.beta.messages.MessageCreateParams;
```